**Worked example: configuring one channel for Claude Tag**

An Owner on a Team plan is setting up `#data-requests` for Claude Tag, Claude working in the company's Slack channels. Access comes from bundles (named sets that include connections and instructions) attached at three scopes. In this invented company they hold the following:

- Slack page (organization-wide root): a Google Drive connection and the instruction "Keep replies short."
- Workspace: a GitHub repository grant and "Link the ticket you worked from."
- `#data-requests`: a BigQuery connection and "Show the query you ran."

In `#data-requests`, Claude Tag has Google Drive, the repository, and BigQuery, because a channel gets everything above it plus its own additions. It receives all three instructions joined in order: Slack page, workspace, channel. The channel's line supplements the other two.

During a long thread, the Owner edits the channel's instruction and adds another connection. The thread continues with its original instructions, since a running thread keeps the skills, plugins, and custom instructions it began with. The new connection works in that same thread when an analyst names the service, because connections and domain rules apply on every request. The Owner checks the edited instruction by starting a new top-level thread.

Next, an analyst wants a Monday-morning report. She asks Claude Tag for the routine in the channel, which is also how members shape channel memory; no settings page creates either. The Owner later reviews the routine on the Activity page's Scheduled work tab and opens the memory files from the ⋯ menu on the channel's page.

When the project ends, the Owner detaches the channel's bundle. BigQuery goes away, while Google Drive and the repository remain available there through the higher scopes.